A developer adapting classroom materials for an education nonprofit wants three handout versions whose core questions match word for word, with extra hints on only one.

The science worksheet template in Anthropic's `k12-lesson-differentiation` skill pulls tasks one at a time from shared content, with N as the task number:

```json
{"type": "from_shared", "key": "tN", "label": "N"}
```

A workspace block follows each task. Investigation and CER (Claim, Evidence, Reasoning) task text is therefore identical on all three tiers and never re-typed. Writing space after each task is automatic, so no answer boxes are added for tasks.

At most one scaffold block, worded "For Task N — ...", sits directly above a task, on the Below tier only. Tier-only add-ons, such as the Above tier's "Go further" extension, get their own headed sections.